**An `execute` override can make the desktop driver's constructor fail**

A computer use driver that defines no keyboard methods can still hit a configuration error at construction if it overrides `execute`, because the Claude SDK then counts it as implementing three keyboard tools. The same error appears for any subclass of the beta class `BetaAbstractComputerToolset20260801` (Python or TypeScript) that implements even one of them. There are two fixes: pass a `confirm` callable, which approves or refuses calls, or switch the tools off in `configs`. The three tools are `type`, `key`, and `hold_key`.